**Been staring at "Sign-up in progress" for Claude Platform on AWS and nothing moves. Is it frozen? What other oddities should I expect?**

The banner doesn't move by design, so stay on the page. **Sign-up in progress** is static and has no progress bar, and AWS takes a few minutes to provision your account.

Two other screens can come up later. If the emailed setup link leads to "Signed in as a different account", click **Log out and continue**, and the page reauthenticates you with the email address that you entered. During sign-in, a "Not found" message might appear briefly while you are redirected. You can dismiss that message and continue with Claude Platform on AWS setup.